**Sensitivity label blocking in the local Microsoft 365 connector**

Sensitivity label blocking keeps Claude in Claude Desktop from reading or changing content with Microsoft Purview sensitivity labels that you list. The local Microsoft 365 connector checks an item's label before handing it to Claude or changing it. It blocks:

- Word, Excel, PowerPoint, PDF, and MP4 files in SharePoint and OneDrive, identified by extension
- Outlook email, including drafts, along with a blocked email's attachments
- Word, Excel, PowerPoint, or PDF attachments that carry a listed label themselves

Attachments in `.doc`, `.xls`, and `.ppt` formats aren't checked for a label of their own.